**`SendUserFile` and attachments on Bedrock or Agent Platform runners**

`SendUserFile` is the tool Claude uses to send files back from a session. Claude can't send files with it in a self-hosted Claude Code session whose model requests go to Amazon Bedrock or Google Cloud's Agent Platform. The inbound direction is closed too: files a developer attaches in claude.ai, the mobile app or the desktop app don't reach the session. Place input files in the repository or on the runner, the process that executes sessions on your infrastructure. Self-hosted environments are in public beta on Team and Enterprise plans.